A training coordinator at a retail chain is preparing a short session for analysts who will start using Alteryx through Claude. She needs a list of the separate abilities that come in the package so she can give each one a slide.

The Alteryx plugin in the Claude plugin marketplace includes three skills, each a named ability aimed at one kind of request:

- `alteryx-asset-discovery` finds and verifies existing Alteryx assets and datasets before a solution is designed or built.
- `alteryx-designer` inspects, builds, edits, runs, repairs and validates Alteryx workflows, macros and analytic apps.
- `alteryx-insights` answers business data questions using the Alteryx One Insights toolset, powered by Alteryx Auto Insights.

Her session therefore needs three skill slides: one on finding what exists, one on building and fixing workflows, and one on asking questions of the data.